**My code reads only the first content block and expects one browser action per response. Why does it miss things?**

That assumption doesn't hold for the browser use tool (`browser_toolset_20260801`). One response can contain several member `tool_use` blocks, and a text block may come before them. In a sample `claude-opus-5-6` response, a sentence of text is followed by two calls:

1. `navigate` with input `{"url": "https://example.com/docs"}`
2. `read_page` with input `{"filter": "interactive"}`

Your executor, the part of your application that drives the browser and produces tool results, runs `navigate` first and `read_page` second. Go through every `tool_use` block in the response's content and run them in the order they appear.